**I built a plugin and tested it in Claude Code. Half my team works on claude.ai and in Cowork, but a plugin is a plugin, so they'll get exactly what I get, right?**

No, don't count on that. A plugin is made of components, such as skills, agents, hooks and MCP servers, and the set of components that loads on claude.ai or in Cowork is different from the set that loads in Claude Code. Seeing a component work in your Claude Code session therefore doesn't show that it loads for a teammate on claude.ai or in Cowork. Before you promise those teammates a feature, check whether the component type behind it is supported where they work.